`AWS_REGION` is the environment variable that holds the region when you set up the SDK client for Claude Managed Agents on Amazon Bedrock (beta). Give it a region where Claude Managed Agents is available. The client directs its Claude Managed Agents requests to a URL with a region placeholder in the host name:

```
https://bedrock.{region}.amazonaws.com/anthropic
```

Set the variable in your environment before creating the client, which in Python is `AnthropicBedrock`.